**Q: I'm new to this. Several people have approved our agent-written PR, so which of those approvals does Agent Approval Check actually count?**

Agent Approval Check, the anthropics/claude-code-action gate that requires human approvals on agent-authored pull requests, counts distinct humans. It accepts two kinds of approval: the latest `APPROVED` review per login, and any `/approve <head-sha>` comment whose SHA matches the PR's current head commit.

Two filters then apply. Only users with write access to the repository count, and the action verifies this for each user through GitHub's collaborators permission API. Logins configured as agents, along with excluded-bot logins, never count toward the total.